Emeka has just connected Claude to his team's event data in Salesforce and is staring at an empty chat box, unsure what sort of request makes sense.

Blackthorn offers typical asks for Blackthorn Forge MCP, its MCP server that lets Claude operate Blackthorn Events. They are written in plain language:

- "What's registration looking like for the Q3 conference, give me the funnel and where people drop off"
- "Clone last year's user conference into a new event for October"
- "Add a dietary-restrictions question to the registration form"
- "Which sponsors haven't been invoiced yet"
- "Export the VIP segment as a CSV"
- "Schedule the reminder email for everyone who hasn't checked in yet"

The examples span reporting, cloning, forms, sponsors, export and email. Emeka can substitute his own event's name, since Blackthorn says the server resolves event names to Salesforce IDs.